**Q: Tool runner compaction vs. doing it myself in a chat loop with the Anthropic Python SDK: who is responsible for what?**

Both replace conversation history with a summary. They differ in who does the work, as the Claude Cookbook laid out in November 2025:

| Aspect | Tool runner (automatic) | Chat loop (manual) |
|---|---|---|
| Trigger | Automatic when the threshold is reached | You implement the threshold check |
| Summary | SDK handles the request | You make an explicit API call |
| History | SDK replaces messages | You replace the list |
| Use case | Agentic workflows with tools | User-driven conversations |

The automatic route is configured through the `compaction_control` parameter with `tool_runner`, and the guide requires Anthropic SDK 0.74.1 or later. The manual route uses ordinary `client.messages.create` calls. For Opus 4.6, the guide recommends server-side compaction.